# Worked example: a first week with Claude Code cloud sessions on a Team plan

Priya joins a company on the Team plan, one of the plans that include cloud sessions along with Pro, Max, and Ultra. On Enterprise she would need a seat that includes Claude Code. Her organization has not turned off personal environments, so onboarding can set up an environment named Default for her.

**Onboarding.** At claude.ai/code she sees a form called **Create your first cloud environment**. Some Team and Enterprise organizations get Default created for them without this step, but hers shows the form. She changes nothing and clicks **Create & finish**, which gives her the same Default environment. A friend on Max never saw the form, since web onboarding on Pro, Max, and Ultra supplies Default automatically. Had she begun in the terminal, Claude Code would have tried to create it, for instance once `/web-setup` had sent her token.

**First tasks.** Default is her only environment, so all her cloud sessions run in it.

**A harder task.** A build must reach a domain outside the default allowlist. That is one of three reasons to configure an environment; the others are needing environment variables for sessions and needing dependencies installed before Claude starts working. She adds a second environment.

**Afterward.** Sessions she starts in the browser, the Desktop app, or the mobile app now use whichever environment the selector displays, while her threads in a project use the one set in that project's settings.